**Q: How do I get the commerce-agents morning digest as a file?**

Pass `--out FILE` to `run_morning_digest.py`, the script in Anthropic's commerce-agents repository that runs the merchant agent's digest without an operator:

```bash
python merchant-agent/managed-agents/scheduled-digest/run_morning_digest.py --out digest.json
```

The script prints two things: the agent's reply and the `present_digest` payload. Adding `--out` writes a JSON file as well as printing, and that file holds the whole result: the prompt, the text, the digest and any other components. In the command above the file is `digest.json`. Without the option, you get the printed reply and payload but not the JSON file.